When a model issues several computer actions in one turn, such as `left_click` followed by `screenshot`, the calls execute one after another and halt as soon as one fails. Each answer goes back as a `tool_result` that repeats the call's toolset marker:

```
toolset_name: "computer"
```

According to the README of the Anthropic Computer Use Demo, both behaviors apply to member calls, the per-action tool calls of `computer_toolset_20260801`.